**Spotting a runaway `/loop` task**

To find a `/loop` task that has run away or become chatty, a Claude Code user can check four per-loop figures: last run, tokens per run, total tokens and run count. They appear in `/usage` under the Loops breakdown, which Claude Code 2.1.243 introduced. That version also made idle loops quieter, since back-to-back wake-ups with nothing for Claude to do now take up one line in the terminal.